**A gateway alias missing from the cost estimate**

When the estimated cost on the Usage page of Claude Desktop on 3P (third-party) omits a model, the cause can be its ID. The app excludes any ID that it cannot match to a Claude model, and an opaque gateway alias, whose name does not reveal the model behind it, is the typical example. Such a model counts toward the estimate only after an administrator adds a rate for it in `inferenceModelPricing`, a managed-configuration key available since version 1.37937.0 that takes effect while `inferenceModelPricingEnabled` is on.